The Meeting SDK Linux high-level scenarios guide, part of the partner-built Zoom plugin in the GitHub repository anthropics/knowledge-work-plugins, sets out a five-step routine for when Zoom's Meeting SDK updates. First, read the release notes for breaking changes. Second, check the header files for the actual method signatures. Third, test compilation with `-Werror=deprecated`. Fourth, update authentication if new token types were added. Fifth, verify that the raw data flow still works. Raw data here means the unprocessed meeting audio and video that a bot subscribes to.